**Decision guide: does SEO Skills cover the task at hand?**

A person choosing a plugin for search engine optimization (SEO) work can check the job against what the SEO Skills listing says it covers. SEO Skills, made by Surendran B, appears at claude.com/marketplace/plugins/seo-skills in the Claude plugin marketplace.

**Is the work SEO or Search Console work for an AI agent?** That is the plugin's stated scope. It supplies 9 SEO and Search Console skills, and the listing says they are for AI agents.

**Does the task match a topic that the listing names?**

- For a move of pages that relies on permanent redirects, which use HTTP status code 301, the matching topic is 301 migrations.
- For work on a page's top-level HTML heading, known as the H1, the listing names H1 alignment.
- For a review of click-through rate (CTR), it names CTR bleed audits.
- The other four topics, in the listing's own terms, are settled-window comparisons, striking-distance wins, branded splits and cannibalization.

**What if the task is not among those topics?** The listing's description names seven topics in total for the nine skills. An SEO task outside those seven is not something the description claims to cover.

**Who stands behind the plugin?** The marketplace credits Surendran B as the maker and marks SEO Skills as "Anthropic verified." The account of what the skills cover comes from the plugin's marketplace listing.